**Design note: HTTP verbs and action paths in the Managed Agents vault API**

Vaults (stores of credentials that Anthropic manages) and credentials (the individual secrets inside a vault) follow the same routing pattern in the Claude Managed Agents beta. A client library can rely on three regularities.

First, reading and changing a resource share one path, and only the verb differs. Updates are sent with `POST`.

| Resource path | `GET` | `POST` | `DELETE` |
| --- | --- | --- | --- |
| `/v1/vaults/{vault_id}` | GetVault | UpdateVault | DeleteVault |
| `/v1/vaults/{vault_id}/credentials/{credential_id}` | GetCredential | UpdateCredential | DeleteCredential |

GetVault responds with the vault's details, while GetCredential responds with the credential's metadata.

Second, archiving is its own operation and is distinct from deletion. It is a `POST` to the resource path with `/archive` appended:

```
POST /v1/vaults/{vault_id}/archive
POST /v1/vaults/{vault_id}/credentials/{credential_id}/archive
```

The first line is ArchiveVault and the second is ArchiveCredential. A wrapper should expose archive and delete as two functions at each level, since the API offers both for vaults and for credentials.

Third, one action path exists at the credential level only. McpOauthValidate checks an MCP OAuth credential:

```
POST /v1/vaults/{vault_id}/credentials/{credential_id}/mcp_oauth_validate
```

This gives `POST` several meanings for an existing credential. On the bare credential path it updates, with the `/archive` suffix it archives, and with the `/mcp_oauth_validate` suffix it validates an MCP OAuth credential. A URL builder that drops a suffix addresses UpdateCredential instead of the intended action.